Claude Opus 4.6, Opus 4.5 and Sonnet 4.6 can turn off thinking on Amazon Bedrock (bedrock-runtime), but they are absent from a shorter AWS list. That list covers Claude Haiku 4.5, Haiku 5.5, Sonnet 5, Sonnet 5.5, Opus 4.7, Opus 4.8 and Opus 5, each able to skip up-front reasoning through `thinking.type` on the Messages API. Haiku 5.5, Sonnet 5.5 and Opus 5 do so only at `high` effort or below. The platform with this seven-model list is Amazon Bedrock, as distinct from bedrock-runtime.